Follow-up prompts in the Claude app can refine a comparison spreadsheet after Claude has created it. Claude can reweight the analysis, add new dimensions, or adjust the criteria to match the user's priorities. For a travel comparison, one such prompt reads: "The current ratings weigh all factors equally, but I care most about culture and food. Can you add a 'weighted score' column that emphasizes those dimensions? Also add a 'language barrier' rating since I don't speak these languages."